An IT administrator at a translation agency keeps an inventory of every add-on that staff connect to Claude, with a count of its tools. A translator has asked for the one from Taiwan's CNA news database.

That connector, 中央社新聞 CNA TAIWAN NEWS, lists 18 tools on its Claude marketplace page. Fifteen of them fall into four groups: four news tools, four photo and video search tools, three fact-check tools and four render tools. The other three stand outside those groups:

```
cna-translation-lookup
cna-word-map
o-info-search
```

Adding `cna-translation-lookup`, `cna-word-map` and `o-info-search` to the fifteen gives the total of 18. The administrator can also record that the connector lets Claude access CNA's proprietary database directly and that it requires an active account.